**An extraction pipeline with no error branch moves to Claude Sonnet 5.6**

A pipeline that parses every response as if it always matched the schema has a gap to close before it runs on Claude Sonnet 5.6. It needs a path for output that fails the schema, and its schemas need to be stripped of nonstandard keywords. The previous model makes no difference, whether Sonnet or Haiku. What triggers both tasks is the use of structured outputs or strict tools.